For Claude Desktop deployments that sign in to a bootstrap server through Entra, the way the scope is written affects token renewal. The `scopes` field of `bootstrapOidc` should use the bare GUID, `CLIENT_ID/.default`, without the `api://` prefix. Writing it as `api://CLIENT_ID/.default` is the likely explanation when the app's silent refresh stops working roughly an hour in. The error code reported for that failure is `AADSTS90009`.